An accountant complains to Felix, who manages the firm's Claude seats, that moving her personal account into the company organization failed. She has checked her own account repeatedly and found nothing wrong.

The problem may sit on the company's side, and the Compliance API shows whether it does. Felix fetches `account_migration_failed` records from `GET /v1/compliance/activities` and reads `failure_reasons`. Values beginning with "target" describe the organization:

- `target_not_enterprise_org`: the organization's plan does not accept the migration.
- `target_membership_not_provisioned` or `target_membership_unassigned_no_seats`: the member has no usable seat in the organization.
- `target_became_inactive`: the organization became inactive before the migration finished.

If Felix sees either membership value, he looks at the accountant's seat rather than her account. Any later retry appears in the feed as a new migration with its own `account_migration_id`.